A dashboard showing zero dropped thinking blocks may simply be blind. The Claude Messages API stays silent about drops of replayed reasoning unless the request opts in to reporting, and code that treats a missing report as a count of zero will record success it never observed. Positive confirmation is an `input_transformations` value of `[]`, which means nothing was dropped and nothing failed. That field exists in the response only when the request included the beta header `thinking-binding-controls-2026-08-01`.